**The incident-responders group**

An incident-responders group gives Claude Enterprise members broader access while they work on an incident. The organization provisions it ahead of time, with a custom role that grants the access responders need. Membership is temporary: a member is added for the duration of the incident and removed when it closes. The group is an optional companion to a temporary spend cap raise through the Spend Limits API, used only when responders need the wider access.